**The `title` and `citations` fields**

`title` and `citations` are the two fields added to a document block (the part of a message that carries a file or text) to enable Claude's citations feature. Setting `citations` to `{"enabled": True}` tells Claude to track where it finds information. In Python, for Claude on Google Cloud's Vertex AI, the additions look like this:

```python
"title": "earth.pdf",
"citations": { "enabled": True }
```